A car rental company's damage-report agent behaves differently depending on where it runs. On a test machine the worker drops a quiet conversation after one minute, while the deployment installed from a Helm chart holds on for half an hour.

Both behaviors are defaults. Self-hosted workers for Claude Managed Agents (beta) have an idle limit, meaning how long they wait on an inactive session before finishing with it. The limit is 60 seconds unless changed, but the `cma-sandboxes` Helm chart launches its workers with 30 minutes.

Each kind of worker has its own setting:

| Worker | Setting |
| --- | --- |
| `ant` CLI | `--max-idle` |
| `EnvironmentWorker` (SDK) | `max_idle` (TypeScript: `maxIdleMs`; Go: `MaxIdle`) |
| `cma-sandboxes` chart | `sandbox.idleTimeout` |

To align the two setups, the team adjusts `--max-idle` on the test machine or `sandbox.idleTimeout` in the chart. With an `--on-work` script, `ant beta:worker poll` ignores `--max-idle`, so it goes on `ant beta:worker run`.